**Troubleshooting: a Claude Slides deck has the wrong fonts or colors**

Claude Slides, which builds decks in a conversation with Claude, can use your brand's fonts and colors when a design system is set up in Claude. If a deck looks off brand, work through these cases.

**The deck followed a different design system than expected.**
Claude picks a design system in a fixed order. Your own default comes first, if you have set one. Without a personal default, it uses your organization's, unless you have turned that off for yourself. With no default at all, Claude asks which design system to use. A personal default therefore takes priority over the organization's.

**This deck needs a design system other than the default.**
Choose it in the message box under + > Design system. Make the choice before you send the request for the deck.

**The design system was made in standalone Claude Design.**
A design system that lives at claude.ai/design has to be migrated before Claude Slides can use it. The migration is done from the Artifacts page, and one person can migrate every design system in the organization, so teammates do not each need to repeat it.

**There is no design system yet.**
Attach a deck or a brand file and ask Claude to match its look, for example: "Match the look of the attached deck." For a lasting fix, set up a design system in Claude, after which every future deck starts on brand.